A warehouse supervisor who trades crypto on weekends keeps his records in Summ, a service that produces crypto tax reports from exchange, wallet and blockchain history. He is tired of clicking through screens and wonders whether he could simply type his questions instead.

The Summ connector, listed on the Claude marketplace with an "Add to Claude" button, is made for that. A connector here is a link between a Summ account and an AI assistant. The listing says it gives the assistant direct access to the account, "so you can work through your data by asking rather than clicking." After connecting, the supervisor can review his crypto transactions, resolve reconciliation issues (problems in the records such as negative balances), and check tax reports, all in plain language.